**Q: Is there a way to show a nicer title for my Claude Code plugin, with spaces and capital letters? I don't want my component prefixes to change.**

Set `displayName` in the plugin manifest, `.claude-plugin/plugin.json`. The UI shows it in place of `name`, and it accepts spaces and whatever casing you like.

```json
{
  "name": "deploy-tools",
  "displayName": "Deploy Tools"
}
```

Your prefixes stay as they are, because `displayName` plays no part in namespacing or lookup. An agent named `reviewer` in this plugin is still `deploy-tools:reviewer`.

One exception affects which label users see. When the plugin is installed from a marketplace and its marketplace entry has its own `displayName`, the entry's value wins over the one in your manifest.